**I fixed how our Go service builds the user profile header, and the 400s from Claude on Google Cloud stopped. Am I done?**

You've fixed one problem, but the absence of errors tells you less than it seems to. Claude Models on Google Cloud (Google managed), which the Go SDK reaches through `vertex.WithGoogleAuth()`, reads the end customer's user profile ID from the `anthropic-user-profile-id` header and rejects a malformed ID with a `400`. That would explain the errors you saw. A request that gets no error, however, hasn't confirmed that the ID matches one of your user profiles. Verify in your own code that each value is the ID of a profile you created, and that the service runs its requests from a Google Cloud project linked to the organization that creates those profiles.